**We're considering a self-hosted environment for Claude Tag. Will the allow and block rules in our Bundles still apply there?**

They might not. Domain entries, the rules in a Claude Tag Bundle that allow or block Claude's requests to hosts, depend on Agent Proxy, which is Claude Tag's network layer. When a request passes through Agent Proxy, a matching allow entry lets it through and a matching block entry refuses it. The environment is the sandbox that Claude works in, and a self-hosted one might bypass Agent Proxy. Entries that you manage with the Claude Tag API (beta, Claude Enterprise organizations only) need Agent Proxy to take effect, so confirm that your environment's traffic goes through it before relying on them.